**`model-selection.txt` in the diagnostic report**

`model-selection.txt` is a file in the diagnostic report of Claude Desktop on third-party (3P). It shows whether the model picker uses an entry's `behavesAs` value, the ID of the Claude model behind an alias. Find the entry's `behavesAs` line: the text `(the picker offers that model's options)` means that the value is in use. To get the file, go to **Help > Troubleshooting > Generate Diagnostic Report**, click **Export to file**, and open the saved `.zip` file.